A logistics company runs on AWS and wants Claude to classify a year of delivery notes cheaply in the background. Before writing code, its developer asks whether bulk processing is still experimental, whether it works on their platform, and whether they must change models.

The Message Batches API, which processes many Messages API requests asynchronously at half the standard cost, is a stable feature. It is available on the Claude API, Claude Platform on AWS, and Claude Models on Google Cloud (Anthropic managed), with stable status on all three. All active Claude models support it, including `claude-haiku-5-5`, `claude-sonnet-5-6` and `claude-opus-5-6`.

The developer can submit the delivery notes as Message Batches through Claude Platform on AWS and keep whichever active Claude model the team already uses.